A podcast-editing assistant ships a revised system prompt and an extra tool while many user sessions already begin with a stored summary. The developer fears those summaries are tied to the old configuration and will be refused.

They remain usable. A `compaction` block, the signed summary produced by on-demand compaction on the Claude API, is accepted by any model that supports the `compact-2026-09-04` beta. It is also accepted alongside whatever `system` or `tools` a later request sends.

There is one cost to weigh. Turns kept after the block may contain `thinking` blocks, and altering `system` or `tools` from what the compaction request had can invalidate that thinking. The change has no further effect. Where that reasoning matters to a session, compact the whole conversation first so no turns are kept, and switch to the new prompt and tools on the next request.